**Q: Why does the approval list spell out all the rejected applicants? "31 declines" would be enough for me.**

The hiring-screener skill in Anthropic's Small Business plugin tells Claude to name every recipient in the list of messages awaiting approval, declines included. It calls a bare count of 31 unauditable. The point of the approval step is that the owner can spot a name sitting in the wrong group, and a number alone hides that.

The skill also explains what is at stake: a misdirected rejection cannot be recalled. It describes a decline sent to someone who was supposed to get an interview invite as the kind of mistake an owner remembers for years.